A proxy or gateway in front of an MCP server can let a bad request through, but the server cannot accept it. For malformed Base64 such as `=?base64?SGVsbG8?=`, or an absent `Mcp-Name` or `Mcp-Param-Region` header whose value sits in the body, rejection with a 400 status is optional for the intermediary. For the server it is mandatory and adds the JSON-RPC `HeaderMismatch` code, now `-32020` and originally `-32001`. This MUST versus MAY split is set out in SEP-2243 for the Streamable HTTP transport, created on 2026-02-04.